To find out whether a task needs a workflow at all, run it once as a single agent call. A result that clears the quality bar ends the question. A result that misses is still useful, because identifying where it falls short indicates which pattern fits. Anthropic recommends this test ahead of any choice among sequential, parallel and evaluator-optimizer workflows in its March 5, 2026 article on common workflow patterns for AI agents.